**Q: I expected Access Transparency to report lots of resource kinds, yet each event I open says "message". Am I filtering something out?**

You aren't. Access Transparency writes an `anthropic_access` event to the Compliance API Activity Feed when Anthropic personnel view your covered content, and the event's `resource_details` object describes what was viewed. Its `type` is an enum that currently has a single value, `message`. The enum is extensible for future resource types, so code that switches on it should have a default branch for values it doesn't recognize.

The companion field, `resource_details.id`, is the identifier of the accessed content:

```json
"resource_details": { "type": "message", "id": "msg_1234ABCD" }
```

Its type is string or null, so check for null before using it as a lookup key.